**Using AWS keys to see an environment's work items**

An AWS region, access key ID, secret access key, session token and Anthropic workspace ID, together with the environment ID, fill in the request for an environment's work items on Claude Platform on AWS. The region appears twice, in the hostname and in the `--aws-sigv4` string, and no environment key is sent.

```bash
curl https://aws-external-anthropic.$AWS_REGION.api.aws/v1/environments/$ENVIRONMENT_ID/work \
    --aws-sigv4 "aws:amz:$AWS_REGION:aws-external-anthropic" \
    --user "$AWS_ACCESS_KEY_ID:$AWS_SECRET_ACCESS_KEY" \
    -H "x-amz-security-token: $AWS_SESSION_TOKEN" \
    -H "anthropic-workspace-id: $ANTHROPIC_AWS_WORKSPACE_ID" \
    -H 'anthropic-version: 2026-10-21' \
    -H 'anthropic-beta: managed-agents-2026-04-01'
```

This is the AWS form of the beta List Work Items endpoint.